Finding out which Datadog metrics and tags exist takes one of several endpoints, according to the datadog-api skill in Anthropic's claude-tag-plugins repository. Names of metrics that are actively reporting come from `GET /api/v1/metrics`, whose `from` parameter is in unix seconds. For a single metric, every actively reporting tag key and value is at `GET /api/v2/metrics/{name}/all-tags`, while its configured tags are at `GET /api/v2/metrics/{name}/tags`. Prefix search via `GET /api/v1/search?q=metrics:<prefix>` is deprecated. Its successor, which lists queryable or tag-configured metrics using `window[seconds]`, `filter[queried]`, `filter[configured]` and `filter[tags_configured]`, is `GET /api/v2/metrics`.